The next-steps decision tree that closes the output of `/legal-clinic:client-intake`, a skill in Anthropic's claude-for-legal legal-clinic plugin, has five default branches: draft the X, escalate, get more facts, watch and wait, and something else. The skill calls these branches "a starting point, not a lock-in." Claude is told to customize the options so they fit what the skill has just produced for the law school clinic.